**Worked example: planning a study path for a retrieval project**

A developer plans to build an application that answers questions over a set of documents, using Claude on Vertex AI. She opens the Claude Academy course "Claude with Google Cloud's Vertex AI" and picks three modules.

*First, the basics.* She starts with "Accessing Claude with the API", because it contains the Vertex AI setup lesson and the lesson on making a request. The same module also teaches accessing the API, multi-turn conversations, system prompts, temperature, response streaming, controlling model output and structured data.

*Second, retrieval.* The module on Retrieval Augmented Generation, abbreviated RAG, is the center of her plan. After the introduction she studies text chunking strategies and text embeddings, then the full RAG flow and its implementation. BM25 lexical search, a multi-index RAG pipeline and reranking results come next, and contextual retrieval is the last lesson. She sets aside 6 minutes for the module's quiz, which is the fifth of the course's nine.

*Third, features.* The lesson that follows the RAG quiz is extended thinking, the first lesson of "Features of Claude". She continues there for image support, citations and prompt caching, including the rules of prompt caching and a lesson showing prompt caching in action.

These three modules account for three quizzes. Six remain: one for each of the other five topic modules, plus the final assessment quiz. The course lists a completion badge at the very end.